**`OpenTelemetry = false` and `ANTHROPIC_OPEN_TELEMETRY=false`**

`OpenTelemetry` is a client setting in the Anthropic C# SDK, and `ANTHROPIC_OPEN_TELEMETRY` is the matching environment variable. Setting either one to false disables the native OpenTelemetry tracing that version 0.6.0 of the Anthropic.Aws package added on 2026-10-14. The first is supplied when initializing the client:

```csharp
OpenTelemetry = false
```

The second is set in the environment:

```text
ANTHROPIC_OPEN_TELEMETRY=false
```